**Setup required after installing the Asana plugin**

Installation alone is not the whole setup for connecting Claude Code to Asana. Users must also configure an Asana OAuth app of their own, which the integration relies on to authenticate with their Asana account. The requirement applies once, not every session. In the Asana plugin from the Claude plugin marketplace, this step comes after installation and is started by running `/asana-setup`.